Step 2 of the `rfq-to-quote` skill in Claude for Manufacturing extracts the RFQ (request for quote) into an intake form. Missing items and ambiguous items are flagged separately, and every tolerance carries a record of how it was read. Each line's `geometry_path` is classified as `C2` for a drawing, `C1` for a STEP file, `B` for a prior part, `A` for text only, or `none`. A package with several attachments counts as one inquiry.